How much faster can a Claude API workload get without added spending, and what would more money buy? The fastest eligible configuration that costs no more per task than the current setup answers the first question. Comparing it with the fastest of all eligible configurations answers the second. Eligibility requires passing the quality bar, respecting any limit on a second wait and staying within the cost limit. These two picks, ranked on the chosen wait and shown next to each other, are the two results of a measured latency search.